Shortly after being claimed, a session on a self-hosted Claude Managed Agents (beta) environment can fall silent: `idle`, stop reason `requires_action`, no error event. The worker's log may explain it as a memory store that would not mount, which made the worker fail the work item. Once the host problem is corrected, the session's work must go back into the queue so another claim retries the mount, and the event that does this is `user.interrupt`.